`STATUS_INVALID_MEDIA_PARAMS` is Zoom RTMS status code 17 and means invalid media params. Codes 18 to 39 of `RTMS_STATUS_CODE` name the problem by media type. Audio takes 18–24 for params, content type, sample rate, channel count, codec, data option and send rate. Video takes 25–30 for params, content type, codec, resolution, data option and FPS. Deskshare takes 31–35 for params, content type, codec, resolution and FPS. Transcript takes 36–37 and chat takes 38–39, each for params and content type. The partner-built Zoom plugin for Claude lists them in this order.